"Who added this token issuer, and who retired the old one?" a team manager asks in chat. Nadia, the administrator of the company's Anthropic organization, has been answering such questions by searching through old messages.

The Claude API's List Federation Issuers endpoint, `GET /v1/organizations/federation_issuers`, gives her a better starting point. In its example response, an issuer includes three pairs of fields, each matching a timestamp with an actor ID:

- `created_at` and `created_by_actor_id`
- `updated_at` and `updated_by_actor_id`
- `archived_at` and `archived_by_actor_id`

To see the retired issuer at all, Nadia must pass `include_archived=true`, because archived issuers are excluded by default. Her request also needs an OAuth access token with the `org:admin` scope, obtained from `ant auth login --scope org:admin` or a workload identity federation rule; Admin API keys are not accepted.